The `review-pr` command in anthropics/claude-code-action, which has Claude review a pull request with five subagents, filters feedback in two passes. First, Claude is told to instruct each subagent to provide only noteworthy feedback. Second, once the subagents finish, Claude is told to review what they returned and post only the feedback that it also deems noteworthy. The wording in `.claude/commands/review-pr.md` is:

```
Instruct each to only provide noteworthy feedback. Once they finish, review the feedback and post only the feedback that you also deem noteworthy.
```